**Does the encrypted safety data in our bucket pile up forever?**

*I'm new to Enterprise Frontier Safeguards. Anthropic writes encrypted files into our own cloud bucket, and I keep seeing "retention period" mentioned. What does that mean? Does this data stay there permanently?*

It doesn't stay permanently. Enterprise Frontier Safeguards (EFS), which is in beta, writes a category of data called Sealed Safety Data to a bucket in your own cloud account. That category consists of prompts, responses, and model reasoning, encrypted in Anthropic's format for automated safety monitoring. It remains in your bucket for only a limited number of days, and that span is what "retention period" means. The count starts when you send the request, and the period is up to 28 days.